**An `undefined` media stream in the Zoom Video SDK for Web**

Getting `undefined` instead of a media stream is the outcome of asking for the stream before joining the session. The Zoom plugin for Claude flags this as a common mistake with the Zoom Video SDK for Web and shows the wrong ordering:

```javascript
// ❌ WRONG: Getting stream before joining
const stream = client.getMediaStream();  // Returns undefined!
await client.join(...);
```

Swapping the two lines corrects it, because a completed `await client.join(...)` has to come before `client.getMediaStream()`.